**After downloading an eligibility list file, how do I know my copy arrived intact, and what do I do if it didn't?**

Check two values. The Download Eligibility List endpoint in the Claude API's beta User Profiles API downloads the file of one version of an eligibility list:

```http
GET /v1/user_profiles/eligibility_lists/{eligibility_list_id}/content
```

Compare your copy's length with the version's `file.size_bytes`, and compare your copy's SHA-256 hash with the version's `file.sha256`. If either one differs, download the file again; a matching length alone is not enough. The endpoint can be called only by platforms that Anthropic has approved for this.